The operations manager of a mid-sized firm is asked by two partners whether they can start using Clio from inside Claude next week, and whether it will cover the courts they practice in. Before answering, he checks two conditions. The Clio plugin for Claude requires Clio Work, so the firm needs that product first. Clio also states that the available features and jurisdictions depend on the user's plan. He therefore cannot promise a particular jurisdiction or feature just from the plugin's general description of docket analysis, drafting or document review. He confirms that the firm has Clio Work, looks at what its plan includes, and then tells the partners which parts of the plugin they can expect to use.